**Which content types are allowed in a browser use tool result on the Claude API?**

Three: `text`, `image`, and `browser_state`. A `tool_result` for a member tool of the `browser_toolset_20260801` toolset may contain only those content blocks.

A `text` block holds a short acknowledgment or the member's output. An `image` block holds a screenshot or zoomed crop, and it is required for `screenshot` and `zoom`. A `browser_state` block reports browser details such as tab titles and URLs. Most results can combine types; a `navigate` result, for instance, is a short acknowledgment plus a `browser_state` block when the tab's URL or title changed. Results for `new_tab`, `list_tabs`, `switch_tab`, and `close_tab` are exactly one `browser_state` block.